Three threads that all show the same `agent` are not a duplicate listing. In a Claude Managed Agents (beta) session, the primary thread's agent may call multiple copies of a single subagent, and the result is multiple threads tied to that one agent. Workflow runs add threads too. The per-agent units that every agent in a multiagent session works in are called session threads.